# `trustBootstrapLocalExec` (deprecated)

`trustBootstrapLocalExec` is a Claude Desktop configuration key that v1.40609.0 (2026-08-27) deprecated in favor of `trustBootstrapDelivery`. It concerns values delivered by a bootstrap URL, the address that serves remote configuration. The old name was accepted until October 7, 2026, 12:00 PM Pacific Time. After the cut-off the key reads `false`, and each user is asked to consent to bootstrap-delivered values. The replacement is written as:

```
trustBootstrapDelivery: true
```